**Porting guide: span content options across Anthropic SDK languages**

A service moving from Python to another language keeps the same OpenTelemetry behavior in the Anthropic SDK, but the option names change. Three options govern the content and labeling of each span, which is OpenTelemetry's record of one SDK operation.

| Python | TypeScript, Java, PHP | C# | Go | Rust |
| --- | --- | --- | --- | --- |
| `traces.content_mode` | `traces.contentMode` | `Traces.ContentMode` | `option.WithOpenTelemetryTracesContentMode()` | `Traces::content_mode()` |
| `traces.max_content_bytes` | `traces.maxContentBytes` | `Traces.MaxContentBytes` | `option.WithOpenTelemetryTracesMaxContentBytes()` | `Traces::max_content_bytes()` |
| `conversation_id` | `conversationId` | `ConversationId` | `option.WithOpenTelemetryConversationID()` | `.conversation_id()` |

**Content mode.** The starting value is `metadata_only`. Prompts and responses appear in spans once the mode is `content`, which the variable `ANTHROPIC_OPEN_TELEMETRY_TRACES_CONTENT_MODE=content` also selects.

**Content limit.** Each span has a content limit of 0.75 MB unless you change it, either through the option or through `ANTHROPIC_OPEN_TELEMETRY_TRACES_MAX_CONTENT_BYTES`.

**Conversation ID.** This value ties several calls together as a single conversation, and the SDK records it in the span attribute `gen_ai.conversation.id`. There is no default, so the ported code has to supply one if the old code did. Choose the value carefully: the ID is exported under `metadata_only` as well as under `content`, so personal data and secrets do not belong in it.

Watch the capitalization when translating: Go writes `ConversationID` inside its function name, while C# writes `ConversationId`.